Per-request context in anthropics/commerce-agents, the repository of a Claude shopping agent and merchant agent, travels in one of two forms depending on the model. With the Claude 5.5 models, such as `claude-sonnet-5-5` and `claude-opus-5-5`, it is a system message kept in the stored conversation. With earlier models it is a second system block. The same split governs the grounding gates and the merchant agent's staging reminder: both are off for the 5.5 models and on for earlier ones.